The recap Claude Cowork wrote for Nadia is accurate, but it doesn't sound like her nonprofit's board reports, and she isn't certain it leads with the right story about the donation campaign.

Two practices get a better draft from Claude Cowork. The first is supplying an example to match: Nadia drops a report she likes into the working folder, the folder on her machine that Cowork reads from, and Cowork matches its structure and voice. The second is asking for options. She adds "draft three versions with different angles" to her prompt and picks the one that works best.

The example addresses how the recap is organized and how it sounds. The request for three versions helps when she hasn't yet settled on an angle and wants to compare several.